Someone watching a Claude response stream in waits first for something to show up: a piece of text or a tool call, which arrives after any thinking is done. That initial wait is measured as time to first output, or TTFT, which the `/claude-api latency-optimize` workflow also names time to first visible output. The number is of little use for a non-streaming application; if a developer chooses it there anyway, the workflow follows the choice and states that limitation plainly.